**Briefing: the user management API prompt in "Scaling agentic coding across your organization"**

Anthropic's guide "Scaling agentic coding across your organization" closes with an appendix that contains a "well-structured prompt example". The prompt starts from this task for Claude Code:

```
claude-code --task "Build a complete REST API for user management with authentication, validation, and comprehensive testing"
```

Requirements then follow under labeled headings, among them tech stack, functional requirements, expected API endpoints and data model requirements.

**Tech stack.** The runtime is Node.js v18+ with Express.js. The database is PostgreSQL, queried in raw SQL without an ORM. JWT tokens handle authentication and must support refresh tokens. The prompt also requires input validation and sanitization, Jest with supertest for API tests, an OpenAPI/Swagger specification as documentation, and three security measures: rate limiting, bcrypt password hashing and CORS.

**Endpoints.** Every route is listed with its HTTP method, path and purpose, in three groups covering authentication, the current user and administrators:

```
POST   /api/auth/register         - Register new user
POST   /api/auth/login            - User login
POST   /api/auth/logout           - User logout
POST   /api/auth/refresh          - Refresh JWT token
POST   /api/auth/forgot-password  - Request password reset
POST   /api/auth/reset-password   - Reset password with token

GET    /api/users/profile         - Get current user profile
PUT    /api/users/profile         - Update current user profile
DELETE /api/users/profile         - Delete current user account
PUT    /api/users/change-password - Change user password

GET    /api/admin/users           - List all users (admin only)
GET    /api/admin/users/:id       - Get specific user (admin only)
PUT    /api/admin/users/:id/status - Update user status (admin only)
DELETE /api/admin/users/:id       - Delete user (admin only)
```

All four routes in the last group are restricted to admins.